Automating a Zoom Virtual Agent knowledge base through the API relies on a Server-to-Server (S2S) OAuth app in the setup described by the virtual-agent skill of the partner-built Zoom plugin (anthropics/knowledge-work-plugins). Three values come with that app: its account ID, its client ID and its client secret. A fourth value, the bearer token used at runtime, is short-lived. In that order, the skill names them:

```
ZOOM_ACCOUNT_ID
ZOOM_CLIENT_ID
ZOOM_CLIENT_SECRET
ZOOM_ACCESS_TOKEN
```